The environment reused for a furniture-rental support agent has restricted networking. When the developer picks it for a new Claude Managed Agents session, the Claude Console's Create session dialog box warns, below **Environment**, that it blocks MCP servers.

The agent needs just one host, reached through an MCP tunnel (research preview on Claude Platform, routing traffic to MCP servers in a private network). Allowing that host is the fix:

1. Note the host on the server card's **Resolves to** line, such as `stock.abcd1234.tunnel.anthropic.com`.
2. Click **Edit environment**; it opens in a new browser tab.
3. Under **Networking**, add the host to **Allowed hosts**.
4. Leave **Allow MCP servers** unchecked, which is the recommended setting.
5. Click **Save** and return to the tab with the dialog box.

An environment that shows no warning needs none of these edits.